A bare enum value is enough when C# code sets the effort level for a Claude API request. Writing `Effort = Effort.Medium` or `Effort = Effort.High` inside an `OutputConfig` initializer compiles as it stands, so no wrapping step is needed. The SDK makes this possible by giving `ApiEnum<string, Effort>` an implicit conversion from the `Effort` enum.

```csharp
OutputConfig = new OutputConfig { Effort = Effort.Medium },
```